A writing assistant shows its replies word by word in an editor sidebar. The developer wants to find out why prompt cache misses happen without giving up that live output.

Cache diagnostics on the Claude API, which reports where consecutive requests diverged, works with streaming. The full `diagnostics` field arrives on the `message_start` event. In the Python SDK, it can be read from the final message. Below, `r1` is the previous response, whose request included `diagnostics`, `SYSTEM` is the same system prompt, and `messages` is the extended history:

```python
with client.beta.messages.stream(
    model="claude-opus-5-6",
    max_tokens=1024,
    cache_control={"type": "ephemeral"},
    system=SYSTEM,
    messages=messages,
    diagnostics={"previous_message_id": r1.id},
) as stream:
    for text in stream.text_stream:
        print(text, end="", flush=True)
    r2 = stream.get_final_message()

diagnostics = r2.diagnostics
```

Text reaches the sidebar through `stream.text_stream`. After the loop, `stream.get_final_message()` returns the message, and `r2.diagnostics` holds the comparison result for logging.